**Missing merge request context in a Claude Code GitLab job**

To write comments or open merge requests, a Claude Code job needs adequate context. When those actions fail in the beta GitLab CI/CD integration, lack of context is one cause to rule out, next to token permissions and the allowed tools. Context can arrive in either of two ways. The job can run in the context of the merge request itself. Otherwise, it has to receive enough information through the variables whose names match `AI_FLOW_*`.